**Side-by-side profile: WideSearch and GDPval as Anthropic ran them**

Two of the benchmarks behind Anthropic's cost-and-intelligence measurements for the Claude Platform test quite different work. Knowing which one resembles your application tells you which results to read first.

| | WideSearch | GDPval |
| --- | --- | --- |
| Authors | Wong et al. | OpenAI |
| Paper | "WideSearch: Benchmarking Agentic Broad Info-Seeking," arXiv:2508.07999, 2025 | "GDPval: Evaluating AI Model Performance on Real-World Economically Valuable Tasks," 2025 |
| Task type | Broad web research | Knowledge work |
| What gets graded | A table with many rows | A deliverable |
| Grading standard | Completeness and accuracy | The task's rubric |
| Size of Anthropic's run | 200 problems | 210 tasks from the released gold set |
| Repetition | 3 runs per configuration | One attempt per task |
| Date | August 1 to 2, 2026 | August 2, 2026 |

An agent that gathers many entries from the web into a table is close to WideSearch. An assistant that produces finished work products is close to GDPval.

Each column carries a qualification. For GDPval, the grader in Anthropic's run was a Claude model, so the absolute scores may differ from GDPval results published elsewhere. Lining up Anthropic's number against an outside one could therefore mislead.

For WideSearch, the table above describes only the main run. Anthropic made a second, smaller run on August 3 to 4, 2026, with 20 problems at 3 runs per problem, and that run supplies the cost-concentration chart. The repetition units differ as well: the main run repeats each configuration, while the smaller run repeats each problem.